**Named paths in the Claude Security plugin's `ci-review` skill**

The Claude Security plugin for Claude Code, kept in the GitHub repository anthropics/claude-plugins-official, includes a skill called `ci-review`, defined in `plugins/claude-security/skills/ci-review/SKILL.md`. It is the scan that the plugin's GitHub Action runs. It works unattended, scanning either a pull request's changes or, on any other event such as a schedule or a manual run, the checked-out branch.

Near its end, the skill lists four named paths under the heading "Environment and Paths (substituted at invocation, use verbatim)". The paths are filled in when the skill is invoked, and the skill says to use them exactly as given. All four begin with `${CLAUDE_PLUGIN_ROOT}`.

| Name | What it is | Path |
|---|---|---|
| SCRIPTS | helper scripts directory | `${CLAUDE_PLUGIN_ROOT}/scripts` |
| REPORT SPEC | the report's Coverage section | `${CLAUDE_PLUGIN_ROOT}/skills/claude-security/specs/report-spec.md` |
| PATCH SPEC | the patch products contract | `${CLAUDE_PLUGIN_ROOT}/skills/claude-security/specs/patch-spec.md` |
| PATCH REVIEW BRIEF | what a patch's researcher is asked | `${CLAUDE_PLUGIN_ROOT}/skills/claude-security/specs/patch-review-brief.md` |

SCRIPTS is the only directory among the four, and it sits directly below the plugin root. The other three are Markdown files in the `specs` folder of the plugin's `claude-security` skill. One of them concerns the scan's report, and two concern patches: PATCH SPEC is the contract for patch products, while PATCH REVIEW BRIEF describes the request put to the researcher of a patch.